Some customers of a Claude Platform OAuth app can be billed only when the back end authenticates as the operator service account, the service account selected on the app's **Client authentication** tab in the Claude Console. In Linked billing (a beta feature where linked customers pay for Claude usage from their own Claude organization), this happens when no customer-specific token was ever issued. One cause is that the customer approved just the deprecated scope, `org:billing_attribution`.